**My settings file already has a `risk_detection` section. Add a second one?**

*I want to turn the feature off on our Kubernetes install of self-hosted Claude Managed Agents, and I'm unsure where the line goes.*

No second section is needed. When a section with that name exists, add the key to it. Each dot in a key is one level of nesting, so `risk_detection.serve` means `serve` inside `risk_detection`. On Kubernetes, the settings sit under `config` in the `server` block that you already have:

```yaml
server:
  config:
    risk_detection:
      serve: false
```

Here `false` turns risk detection off. Saving the file isn't the last step, because you also have to apply the change.